**Where schema changes for the email-agent demo live**

When the email database of the email-agent demo needs a schema change, such as a new column on the `emails` table, that change is kept as an SQL migration file. A developer working in the anthropics/claude-agent-sdk-demos repository finds these files in the demo's `database/migrations` directory. The migration that stores IMAP server UIDs, for example, sits at the path `database/migrations/add-imap-uid.sql`.